Sofia, a platform engineer at a media agency, has tuned a sandbox setup under her individual account, with network access arranged the way her build scripts need. She plans to point the team's Slack channel at it so that Claude runs there.

Claude Tag calls such a setup an environment: the sandboxed compute configuration a session runs in, including its network access setting. A session is the unit of work behind one conversation.

Her plan hits a requirement. Environments set for channels must be scoped to the organization, not to an individual account. Sofia needs an organization-scoped environment with the network access setting her scripts depend on, and that is the one to set for the channel. The setting matters because an outbound request that no rule, domain entry or environment network access setting allows is blocked.